A developer building a bookkeeping assistant in Go wants a human to confirm before Claude posts a journal entry. She wraps the SDK's automatic tool loop in her own loop, inspects each turn, and tries to skip the calls she dislikes. The entries get posted anyway.

This follows from how `BetaToolRunner` works. It is the beta helper in the Anthropic Go SDK's `toolrunner` package that drives a tool-use loop on the Claude API. The runner always executes the tools Claude calls, and it appends both the assistant message and the tool results itself. Code in the surrounding loop therefore has no way to refuse a call.

The confirmation belongs inside the tool's handler, the Go function she passes to `toolrunner.NewBetaToolFromJSONSchema`. If the handler checks for approval first and returns an error on refusal, the entry is never posted and Claude receives an error result.